**Q: I assumed mgdb pulls live from the archives, so a genome released last week should turn up. Is that how it works?**

That isn't how mgdb works. The data in this metagenomic database plugin for Claude is a fixed snapshot, and genomes released after early February 2026 are not included. Although the proteins come from genomes and metagenomes in public sequence archives, the plugin reflects that snapshot and does not track newer releases. A genome released in March 2026, for example, falls past the cutoff, so Claude won't find it through mgdb.